**Moving the idle compaction threshold**

A context of 200,000 tokens is the default size at which idle compaction applies to a Claude Code conversation; the feature is enabled by default wherever its conditions are met. On v2.1.290 or later, `CLAUDE_CODE_IDLE_COMPACT_MIN_TOKENS` changes that threshold. The floor is 100,000 tokens, so `50000` is treated as `100000`. Anything that isn't a positive whole number, `0` included, is ignored. Disabling idle compaction is done separately, by setting `idleCompaction` to `false`.

```json
{
  "env": {
    "CLAUDE_CODE_IDLE_COMPACT_MIN_TOKENS": "120000"
  }
}
```